# Sponsor's checklist for an accepted MCP deprecation SEP

When a Specification Enhancement Proposal (SEP) that deprecates a Model Context Protocol (MCP) feature is accepted, the work is divided. The author edits the draft specification in the SEP's own pull request, and the sponsor verifies those edits before setting `final`.

**Four edits to verify**

1. The feature's entry in `schema.ts` has a `@deprecated` JSDoc tag that cites the deprecation SEP and the revision in which the deprecation takes effect.
2. The feature's specification prose carries a deprecation notice with the same information.
3. That revision's `changelog.mdx` records the deprecation under "Deprecated". This heading and "Removed" are standing headings, next to Major, Minor and Other.
4. The Deprecated registry, `docs/specification/draft/deprecated.mdx`, lists the feature.

**Four items in the registry entry**

The entry needs the deprecation SEP, the revision in which the feature became Deprecated, the migration path, and the earliest removal. The registry is the single list of every Deprecated or Removed feature, so an omission there leaves that list incomplete.

**What the SEP itself must contain**

The edits draw on the content of the proposal, which has four mandatory parts. It identifies the feature by name, linking to the specification prose and, where applicable, to the `schema.ts` definition. It gives a rationale measured against the deprecation criteria. It documents a migration path or states outright that none is required, so silence on migration does not satisfy the rule. It specifies the minimum deprecation window, meaning how many months the feature must remain Deprecated. SEP-2577 shows these parts in a worked example of a deprecation SEP.